When a tool raises an exception during a run with the `anthropic` Ruby gem, the failure is reported to the model rather than counted among the SDK's own errors. It is turned into a `tool_result` with `is_error: true`, and by design it has no place in the `Anthropic::Errors::Error` hierarchy. This is how exceptions from tools are handled inside the SDK's tool runner.